AWS, Google Cloud, and Microsoft are Anthropic's cloud partners for Claude. According to Anthropic, many of the world's leading companies access frontier Claude models on these three platforms. Anthropic names them under the heading "Cloud partners" on claude.com/partners, where cloud partners form a category separate from the services partners and resellers who help businesses buy, deploy and build with Claude.